# Support chat: which number should a top-up start from?

*A developer runs a multiagent session on Claude Managed Agents (beta, header `managed-agents-2026-04-01`). The session has a budget, a hard cap on its cost at public list rates, and is paused at `budget_reached`.*

**Developer:** My `max_list_cost` is `"125"`, but the session's `usage.list_cost` says 128 cents. Did the cap fail?

**Engineer:** It held. The request that crossed the cap finished before the pause, so a reading at or a fraction past the cap is expected. The session object's `budget` and `usage` are the pair to watch (`Budget` and `Usage` in C# and Go).

**Developer:** I summed `usage.list_cost` across my thread retrievals and got less than 128. Can I base the new cap on that?

**Engineer:** No. Every thread's figure is rounded on its own and omits the session's running-time cost, so the sum doesn't reproduce the session figure exactly. Enforcement uses the session figure.

**Developer:** Could I add the running time myself from each thread's `active_seconds`?

**Engineer:** Runtime cost is priced on the session's `usage.active_seconds`, and that field counts overlapping activity from concurrent threads once, not once per thread. Adding up threads that overlapped would count shared time repeatedly.

**Developer:** So what do I send?

**Engineer:** Ignore the old 125 and start from the session's reported 128. Add a cent or more, so `"129"` at minimum. The reported value is rounded to whole cents and may be slightly under the exact cost that the update check compares against, which makes `"128"` unreliable. Go higher than `"129"` if you want room for real work.